**"Legacy" on the Claude Enterprise Analytics API report endpoints**

The legacy label applies to `usage_report`, `cost_report`, `user_usage_report` and `user_cost_report` under `/v1/organizations/analytics/`. All four remain supported, so a Claude Enterprise organization is not required to leave them. An organization that does choose `/analytics/usage` and `/analytics/cost`, the endpoints of the beta Usage and Cost Analytics API, keeps its existing key. The single new header is this one:

```
anthropic-beta: analytics-usage-cost-2026-08-24
```